`anthropic::StreamError::Event` is how the Claude API Rust SDK represents an API error that occurs in the middle of a stream, meaning a response opened with `client.messages().create_stream(params)` that has already begun. It has a `kind()` method. Since the SDK doesn't retry a stream after it starts, this error reaches the calling code with no automatic second attempt.